An escape-room designer is building a tool that checks whether a chain of puzzles can actually be solved in order. Two colleagues each sent her a snippet for making Claude reason before answering, and the snippets disagree.

Both are real, because the Claude Messages API has two thinking mechanisms, and thinking can help Claude with very hard tasks like this one. Adaptive thinking lets Claude determine when and how much to think:

```json
"thinking": {"type": "adaptive"}
```

Manual extended thinking is the legacy mechanism, written as `thinking: {"type": "enabled", "budget_tokens": N}`, where `N` is a target number of thinking tokens.

Her choice follows from the model version. Claude 4.7 and later models don't support the manual form and return a 400 error for it. Her tool calls Claude Opus 4.8 (`claude-opus-4-8`), so the adaptive snippet is the one to keep.